The `.mcp.json` file of the `ip-legal` plugin in Anthropic's claude-for-legal repository ships with five connectors configured. Solve Intelligence covers patent and non-patent literature search, SEP technical standards, prior art and claim analysis. CourtListener supplies U.S. court opinions, PACER dockets and citation verification. Descrybe offers primary law research by concept or wording, citation treatment and quoted-language verification. The remaining two are Slack and Google Drive.